**Q: My Claude Managed Agents session stopped with `budget_reached`. Is it dead? I set the amount to "500" and expected $500 of room.**

A: It is paused, and the amount is smaller than you thought. A budget's amount is in cents, so "500" means $5. A session budget, added on August 7, 2026, is a hard cap on that session's spend, priced at public list rates. On reaching the cap, the session pauses with the `budget_reached` stop reason instead of starting new model requests. Change or remove the budget and the session resumes; for $500, the amount is "50000". If the session came from a deployment, check there too, because deployments accept the same budget and apply it to each session they start.